Fast mode pricing, in USD per million tokens, is as follows for Claude Fable 5.2 and Claude Opus 5:

| Model in fast mode | Input | Output |
|---|---|---|
| Claude Fable 5.2 | $16 | $80 |
| Claude Opus 5 | $10 | $50 |

Claude Mythos 5.2 in fast mode is priced the same as Claude Fable 5.2 in fast mode on the Claude API.